A podcast-hosting service renders its pages from one shared layout template and runs two deployments. One permits inline styles. The other sends a Content Security Policy (the page's rules on what the browser may load and apply) that forbids them. A developer adding a "Log in with Claude" link needs to know where its styling belongs in each.

Anthropic supplies the CSS of the Claude button, used with Claude Platform OAuth, as a `<style>` block that defines `.claude-button` and its related rules. On the permissive deployment, that block goes in the page's `<head>`. On the strict deployment, where the policy doesn't allow inline styles, the developer copies the rules out of the block and puts them in the site's style sheet instead.

Since Claude Platform OAuth is in beta, its behavior can change, and it might not suit production use.